A solutions engineer is preparing for a call with a fitness startup whose classes run in Zoom Video SDK sessions. The ticket says only "need recording", but later messages describe getting the class media out of the session. The engineer wants guidance that fits this mismatch.

The Zoom plugin for Claude, found at `partner-built/zoom-plugin` in Anthropic's knowledge-work-plugins GitHub repository, has a note for it at `skills/video-sdk/linux/examples/cloud-recording.md`. The note is meant for cases where someone asks for "recording" but the real requirement is media output or export behavior in a Video SDK session. Its instruction is to clarify two points with the customer. Meeting cloud recordings are managed via Meeting product settings and REST APIs. Video SDK sessions have a different lifecycle, and some "recording" requests actually mean "I want media output". The engineer opens the call with that distinction.